**Q: Our MCP server grants no-expiry webhook subscriptions, but they live in RAM. Clients will just resubscribe after we redeploy, so that's allowed, isn't it?**

It isn't. The Model Context Protocol (MCP) Events extension (SEP-3415, created 2026-10-05, status Final) says that a server granting long or no-expiry TTLs MUST retain those subscriptions for the lifetime it granted, including across restarts.

Relying on clients to resubscribe at their next refresh cycle works for short grants. A client granted no expiry (`refreshBefore: null` in the `events/subscribe` response) is not required to refresh at all.

Either store the subscription state durably, or grant short TTLs and keep it in memory. When a client requests `ttlMs: null`, a server unwilling to grant no expiry returns a finite `refreshBefore`.